**A handover conversation about bucket alerts**

Two engineers are discussing customer-owned storage, where Anthropic writes to buckets that their organization owns and checks them daily. They use organization webhooks, in beta on the Claude API.

**New engineer:** Do I need to write code to subscribe to `external_storage.failed` and `external_storage.recovered`?

**Outgoing engineer:** Not if you have the `admin` organization role. Open platform.claude.com/settings/webhooks in the Claude Console and pick the **Organization** tab. It handles endpoints for storage events and encryption key events, as an alternative to the Admin API. Copy the signing secret when it appears, because the page displays it one time, on creation or on replacement.

**New:** Once that's done, can I wait for events?

**Outgoing:** No. Anthropic won't tell us if it drops an event or disables the endpoint. Adding event types for the first time is itself a moment to catch up, and so are an outage on our side and turning the endpoint back on. We also do it on a schedule, once a day.

**New:** What does catching up involve for storage?

**Outgoing:** Make sure the endpoint's `state` is `enabled`. Then list our buckets and read the status of each one that the daily check covers. A `status.healthy` of `false` gets the same treatment as a storage event: tell our Anthropic account team at once, one time per failure, work on the bucket, and fetch it again about a day after `status.last_checked_at`.

**New:** And if it says healthy?

**Outgoing:** Look at the timestamp too. If `status.last_checked_at` is over 2 days old, report that to the account team.